**Q: What does Claude Code do if the API stream just stops sending data? Does it sit there until I kill it?**

Not since version 2.1.105. That release of Claude Code improved its handling of stalled API streams. A stream that delivers no data for 5 minutes is now aborted, and the request is retried in non-streaming mode. The earlier behavior was the one you describe, where a stalled stream could hang indefinitely. The trigger is 5 minutes without any data arriving on the stream.